**Three kinds of fields in Claude Code hook JSON output**

The JSON output object of a Claude Code hook supports three kinds of fields. Universal fields, such as `continue`, are accepted by every event. Top-level `decision` and `reason` are used by some events to block or provide feedback. `hookSpecificOutput` is a nested object for events that need richer control, and it requires a `hookEventName` field set to the event name:

```json
{
  "hookSpecificOutput": {
    "hookEventName": "PostToolUse",
    "additionalContext": "This file is generated. Edit src/schema.ts and run `bun generate` instead."
  }
}
```